**Q: We changed the OAuth metadata for our MCP server. Do we need to wait for each Claude user's cached copy to expire? And will what we do on staging affect production?**

No on both counts. Claude's cache of OAuth discovery metadata, meaning your protected resource metadata and the authorization-server metadata it points to, holds one entry per server URL. All Claude users who connect to the same server URL share that single entry, so there is no per-user expiry to wait for. Distinct URLs cache independently, which means a staging URL and a production URL each have their own entry. The delay to plan for is the staleness window on that shared entry, about five minutes by default.